**The store closes while the chat is still open**

Shoppers sometimes chat with a garden center's assistant across closing time. At 6 p.m. the app must tell Claude to stop offering same-day pickup. The current code rewrites the system prompt at the top of the request, and since that changes the start of the prompt, the cached conversation stops being reused.

A mid-conversation system message solves this on Claude Platform. It is a system instruction added partway through a conversation, and it changes neither the top-level system prompt nor the cached prefix before it.

At closing time the app leaves the original system prompt exactly as it was and adds a system message at the current point in the conversation, saying that pickup is now next-day only. Everything earlier stays identical, so the cached prefix remains usable while Claude receives the new rule.